**I want a break from Claude Code in VS Code. Is removing the extension my only option?**

You have two options. Open VS Code's Extensions view, select **Claude Code**, and choose one of these actions:

- **Disable** turns the extension off and keeps it installed.
- **Uninstall** removes the extension.

For a break, **Disable** fits, because the extension stays installed. The **Disable** button's dropdown also offers **Disable (Workspace)**, which turns it off for the current workspace.

If you choose **Uninstall**, the extension leaves data behind and the Claude Code CLI can reinstall it. Afterward you can remove that data and keep the CLI from reinstalling the extension.